A consultant's Python script asks an agent for a hiring proposal and reads it from the streamed reply. Some runs return the full text, while others leave her with almost nothing, though the agent clearly did the work.

She has hit a pitfall of plan mode in the Claude Agent SDK, the mode set by `permission_mode="plan"` in which the agent plans without executing. The Claude Cookbook chief of staff notebook, configured for `claude-opus-5-5`, lists three ways the agent may deliver its plan:

1. As direct text in the message stream, which is the ideal case.
2. With the Write tool, which saves files, to `~/.claude/plans/`, Claude's internal plan system.
3. With the Write tool to a custom path.

Her script covers only the first. Robust capture code handles all three: it collects streamed text, records the content of Write tool calls, and checks `~/.claude/plans/` as a safety net.